**Q: I thought Cowork started from a blank slate, but it seemed to know things I'd only told Claude in chat. Can I switch that off partway through a task?**

What you noticed is shared memory. In Claude Cowork sessions in the cloud, Claude begins with what it already remembers from your chats, and the sharing goes both ways: what comes up in a Cowork task carries back to chat.

You can't switch it off midway. Memory is set when the task starts and can't be changed later. To run a single task without memory, open the "+" menu and turn "Memory" off before you send the first message.